**Q: New here and a little nervous. Could Claude send my old customers an offer before I've seen it?**

The review-reputation skill in Anthropic's Small Business plugin is written to prevent that. Every win-back, meaning a message to a customer who has stopped ordering, is drafted for the owner's approval and sent one at a time. The approval covers two things: the message itself and the offer inside it. The skill explains the second part this way: "An offer that goes out before the owner has agreed to honor it turns a churn problem into a refund problem." Claude is also told to confirm what you can honor before it drafts anything, and never to invent a discount or credit.